A grader crash in a Claude Platform eval is recorded on the affected row as `status: error`, and it does not count as a failure of the model under test. The grader, which is the function that turns an output into a score, should be built to avoid that situation on long responses: it has to process the longest output a model might produce without truncating it, timing out or crashing.